A hotel group's concierge system has a C# service that reaches Claude on Microsoft Foundry and a Ruby booking app that uses Amazon Bedrock. The architect wants declined guest questions passed to a backup model in both, without two home-grown retry libraries.

Client-side fallback, middleware that resends a refused request to the next listed model, covers both stacks. Seven Claude SDKs include it: Python, TypeScript, C#, Go, Java, PHP and Ruby.

It is in beta on each of these platforms:

- Claude API
- Amazon Bedrock, including bedrock-runtime
- Claude Platform on AWS
- Claude Models on Google Cloud, both Anthropic managed and Google managed
- Microsoft Foundry

Each service adds the middleware to its client with a list of fallback models and calls the beta Messages method. The client-side fallback reference gives the middleware's names and options for each language.